**Helm 4.0.0 through 4.1.0 with self-hosted Claude Managed Agents**

Helm versions 4.0.0 through 4.1.0 should be avoided when deploying self-hosted Claude Managed Agents on Google Kubernetes Engine (GKE) 1.36.3-gke.1767000 or later. The sandbox chart, `cma-sandboxes`, which runs the dispatcher and the sandbox pods, does install with these versions. The problem appears afterward, when the chart can refuse a later `helm upgrade`. A successful first install therefore doesn't show that the Helm version is suitable.